**The Config page in Claude for Government**

The **Config** page in the Claude for Government admin portal is where tenant administrators and organization owners set product behavior for the people they manage. Its sidebar lists categories, such as **Product availability**, and every setting appears under its category. A setting can be set at both the tenant level and the organization level unless that setting is noted as an exception. Some settings name a minimum product version, for example Claude Desktop 2.110.0 or later for **Scheduled tasks**, and versions older than that minimum ignore the setting.